**Q: I heard you can click on part of a design in Claude Design and just say what you want changed. Is that real, and does it need any setup?**

It is real, and it has one prerequisite: dictation must be enabled on your device. With that on, select "comment" and click into the comment box. Your spoken words appear in the box as if you were typing them. Anthropic product designer Nate Parrott calls this practice "Point and talk" in his July 24, 2026 article on Claude Design. He recommends clicking on the element and speaking instead of writing a paragraph that identifies which element you mean.